**Q: I disabled `zoom` on Claude's computer use toolset to save implementation work. Now clicks on small checkboxes land just beside them. Related?**

Quite possibly. The `zoom` member lets Claude inspect a region of the screen at full resolution, and keeping it enabled and implemented is a recommended remedy when clicks reach the right area but miss the target.

Near misses like these usually have one of three causes: the target is very small, detail was lost when a 4K or larger capture was downscaled, or the aspect ratio was distorted. So besides restoring `zoom`, check your capture pipeline. Capture at a lower DPI or crop to the region that matters, and preserve the aspect ratio whenever you resize a screenshot.